One counter wasn't enough for a moving company's route-quoting agent: it knew how long Claude had been silent but not how often it had already been asked to speak.

Anthropic's Python example for the Claude API keeps two, `quiet_steps` and `reminders`. `spoke` is true when the step showed the user text or a progress update, and `REMINDER` is the request for an update.

```python
QUIET_LIMIT = 5
MAX_REMINDERS = 3

if spoke:
    quiet_steps = reminders = 0
else:
    quiet_steps += 1
if quiet_steps >= QUIET_LIMIT and reminders < MAX_REMINDERS:
    messages.append(
        {"role": "system", "content": REMINDER, "clear_at": "next_user_message"}
    )
    quiet_steps = 0
    reminders += 1
```

Five silent steps precede each reminder, and at most three go out while the silence continues. Once Claude speaks, both counters return to zero. The entry with `clear_at` is a turn-scoped system message, in beta under `mid-conversation-system-clear-at-2026-08-21`.